**Practice set: will the Claude API accept this thinking budget?**

With extended thinking, a deprecated Claude API setting for earlier models, `budget_tokens` fixes how much Claude may think. Assume Claude Haiku 4.5 (`claude-haiku-4-5-20251001`) and no interleaved thinking, which is thinking after tool results. Judge each request fragment.

```json
{ "max_tokens": 4096, "thinking": { "type": "enabled", "budget_tokens": 1000 } }
```

```json
{ "max_tokens": 4096, "thinking": { "type": "enabled", "budget_tokens": 1024 } }
```

```json
{ "max_tokens": 4096, "thinking": { "type": "enabled", "budget_tokens": 4096 } }
```

**First fragment: rejected.** A budget of 1,000 is short of the minimum, and the API answers with the 400 `invalid_request_error` `thinking.enabled.budget_tokens: Input should be greater than or equal to 1024`. A value of 1,024 or higher clears it.

**Second fragment: the budget is valid.** The minimum is inclusive, so exactly 1,024 passes, and it sits below `max_tokens`.

**Third fragment: rejected.** Without interleaving, the budget has to be strictly smaller than `max_tokens`, and a tie fails. The 400 `invalid_request_error` opens with "`max_tokens` must be greater than `thinking.budget_tokens`". There are two repairs. Keep the 4,096 budget and lift `max_tokens` to, say, 8,192, or keep `max_tokens` and shrink the budget to, say, 2,048.

**Extension question.** Is `max_tokens` always the ceiling? It isn't. That limit, and its error, apply only when interleaving isn't in effect. With the `interleaved-thinking-2025-05-14` beta, which works only on certain models, the upper bound is the model's context window size, and the budget may equal that size but not exceed it.